**Q: I ran the eval cell in the content moderation notebook and only got two rows per domain, but the published page shows far more. Did something break?**

Nothing broke. The evaluation cell in the Claude Cookbook notebook "Content policy enforcement with Claude" runs 2 samples per domain by default so that it stays cheap, while the committed outputs come from a full run. This Python code controls it:

```python
FULL = os.environ.get("RUN_FULL_EVAL") == "1"
PER_DOMAIN = None if FULL else 2
```

To get the full 22-sample table, set `RUN_FULL_EVAL=1` in your environment or run `evaluation/run_eval.py`. The notebook makes real API calls, taking roughly 10 to 15 minutes and about a dollar with defaults, and `RUN_FULL_EVAL=1` doubles that.